Each dawn, a scheduled job at a ski resort turns sensor readings into a friendly snow report. The operator wants it to run from one terminal command against the resort's Google Cloud project, and his first idea is Anthropic's `ant` command-line tool.

That tool is the wrong pick here: the `ant` CLI doesn't support Claude Models on Google Cloud (Google managed), the offering that Google operates in Agent Platform. Two calling methods do work.

cURL keeps the job in the shell. It targets an Agent Platform endpoint URL ending in `:rawPredict` and can use a token from this command, once `gcloud auth login` or `gcloud init` has been run:

```bash
gcloud auth print-access-token
```

The Anthropic client SDK is the alternative. In Python he would install it with `pip install -U "anthropic[vertex]"` and use the `AnthropicVertex` client, which authenticates with Application Default Credentials.